**Funny timing: right around when our organization ran out of credits, Claude Managed Agents started refusing tool calls instead of asking us. Is that related, or a coincidence?**

It can be related. Under the `auto` permission policy, the server evaluates each tool call, and reaching no determination does not always lead to a pause for your approval. The server can deny the call instead, and an organization that is out of credits or at a spend limit is one example of when that happens. The event then shows top-level `evaluated_permission: "deny"` with this `evaluation`:

```json
{ "type": "auto", "evaluated_permission": { "type": "deny", "reason_code": "indeterminate" } }
```

Here `indeterminate` says that the server made no determination, which differs from a `high_risk` denial. Your client cannot override a denial under `auto`: a `user.tool_confirmation` for it gets a 400.